Streamline Icons, Streamline's plugin in the Claude marketplace, is not limited to Streamline's own icons, illustrations, elements and emojis. It can also insert assets from open-source sets. The listing names four such sets as examples: Lucide, Heroicons, Phosphor and Font Awesome.